Anthropic's article "Build responsive web layouts" (October 10, 2025) explains that layouts break when fixed-width elements, inflexible grid configurations or rigid container constraints can't adapt to narrower screens. It lists three common culprits: containers with fixed pixel widths instead of max-width values, CSS Grid configurations that use `repeat()` with fixed pixel columns, and absolute positioning that assumes specific viewport dimensions. Claude Code can analyze stylesheets for these patterns, the article says, and suggest fluid alternatives such as max-width with percentage-based constraints or auto-fit Grid columns with `minmax()`.